**Managing Zilliz Cloud with a Claude marketplace plugin**

Someone looking through the Claude plugin marketplace on claude.com for a way to manage Zilliz Cloud will find a plugin built for that job. Management of Zilliz Cloud is its stated purpose, and its maker is Zilliz itself. In the marketplace the plugin is named simply Zilliz.